A marketer for a budgeting app notices that people who set savings goals stay subscribed longer, and he wants to announce that the goals feature keeps customers around. The statistical-analysis skill in Anthropic's Data Analyst plugin warns that correlation is not causation and tells Claude to explicitly consider three other explanations whenever it finds a correlation. Reverse causation means that B may cause A instead of A causing B. A confounding variable is some C that causes both A and B. Coincidence is the third, since with enough variables, spurious correlations are inevitable. The skill illustrates the limit with a pair of sentences. One can say "Users who use feature X have 30% higher retention". Without more evidence, one cannot say "Feature X causes 30% higher retention". The marketer's finding supports a statement of the first kind only.